**Q: My draft from the privacy-legal dsar-response skill has bracketed labels like `[settled]` and `[verify-pinpoint]` after citations. What do they mean?**

They are the tiers that the skill, from anthropics/claude-for-legal, tells Claude to put on citations drawn from model knowledge. There are three:

- `[settled]` marks stable, well-known statutory and regulatory references unlikely to have changed, such as GDPR Art. 33, CCPA § 1798.100 and FTC Act § 5. These are still verified before filing, at lower priority.
- `[verify]` marks specific implementing regulations, agency guidance, case holdings, thresholds, effective dates and post-2023 amendments.
- `[verify-pinpoint]` marks subsection letters, volume/page numbers, paragraph numbers and regulatory subpart references. The skill says these carry the highest fabrication risk and should always be verified against a primary source.